Redaction has to happen before a local MCP server's tool hands back its output. Whatever is returned becomes part of the chat transcript, where the user can read it and where any log export will contain it too. This point about tool result visibility is one of the rules on secrets in `local-security.md`, the hardening reference that accompanies the `build-mcpb` skill of Anthropic's `mcp-server-dev` plugin.